**A local tool that exists only for some operating systems**

A tools engineer distributes a local MCP server to a mixed fleet through `managedMcpServers` in a third-party (3P) deployment of Claude Desktop. It has builds for Windows and macOS only, and he has been filling the top-level `command` with a placeholder.

Since Claude Desktop v5.1231.0 (2026-11-10), a local server can leave out its own `command` if `platformOverrides` names only `win32`, `darwin` or `linux`, each with a `command`. The server then runs only on the systems named. He can drop the placeholder and give `win32` and `darwin` a `command` each.

All devices must be updated first. Older versions drop such a server, and if that empties the list, they block plugins' MCP tools.